# Questions and Answers: Accounts, Keys and Diagnostics in Early Claude Code

**When could Claude Max subscribers first use Claude Code?**
Version 0.2.96, released May 1, 2025, announced that Claude Code could also be used with a Claude Max subscription.

**Was Claude Code generally available at that point?**
Not yet. General availability came with version 1.0.0 on May 22, 2025, and that release introduced the Sonnet 4 and Opus 4 models.

**How were dynamically generated API keys handled?**
Through `apiKeyHelper`. Version 0.2.74 (April 18, 2025) added support for refreshing such keys with a TTL (time to live) of 5 minutes. The other change in that release concerned the Task tool, which gained the ability to perform writes and run bash commands.

**Which release introduced `CLAUDE_CODE_API_KEY_HELPER_TTL_MS`?**
That environment variable first appeared in version 0.2.117 (May 17, 2025), about a month after key refreshing was added.

**What else changed in 0.2.117?**
It introduced `settings.cleanupPeriodDays` and a `--debug` mode. It also carried a breaking change: `--print` JSON output started returning nested message objects, so that new metadata fields could be introduced in a forwards-compatible way.

**Where did a user look for account status?**
Version 0.2.105 (May 8, 2025) moved system and account status to the `/status` command.

**How could a user inspect a long tool result in full?**
Pressing ctrl+r displayed the complete output, starting with version 0.2.54 (April 2, 2025).

**Which shortcuts moved through menus?**
Version 0.2.61 (April 2, 2025) added two sets: j/k in the vim style and Ctrl+n/p in the bash/emacs style.